The backend of a newsletter editor holds a refresh token for each writer who signed in with Claude from the editor itself. A teammate adding sign-up through the editor's Claude connector suggests asking for the same scopes in both places, for symmetry.

In signing in with Claude, which is a beta service, that symmetry is a pitfall. During connector sign-up, the authorization server sends a sign-in request to `auth.claude.com` to learn who the person is, and `offline_access` stays out of that request's `scope`. A new sign-in with `offline_access` can end the refresh token that the product already has for the person. The newsletter editor still has a place to get a refresh token: it requests one when the writer signs in from the product.